**The 2000-file limit in classic Claude projects**

The file count limit for a classic project in Claude is up to 2000 files stored in their original format, such as PDFs and images. Some content is excluded from the count: pasted text, files converted to text, and files synced from Google Drive or GitHub. This limit applies to classic projects, and the new version of projects has different limits.